**Q: What if PayPal still rate-limits the 7-day query? Does the whole invoice-chase run stop?**

A: The run continues. In Anthropic's small-business plugin, the invoice-chase skill tells Claude to respond to a 429 rate limit error on a 7-day PayPal query by retrying immediately with a 3-day window, because the narrower window reduces the response payload and usually succeeds. If the 3-day retry also returns 429, the PayPal cross-reference is skipped entirely for that run. Every customer in the batch is then flagged "PayPal unavailable — verify manually" in the summary table, and the work proceeds with QuickBooks-only scoring. The caveat must not be silently dropped, since the owner needs to know the cross-reference was skipped before approving any sends.